Tomás, a security analyst at an architecture firm, has finished standing up the server that will approve or reject colleagues' prompts to Claude. He now needs to find out where the connection gets set up and whether his own account is allowed to do it.

The feature is inference hooks, which in Claude Enterprise send each governed prompt to an AI security server and wait for an allow or deny verdict before inference starts. Owners and Primary Owners of the organization configure it. If Tomás holds neither role, he has to ask someone who does. That person opens the Inference hooks admin page, which sits under Data and privacy. The page has a switch labeled "Enforce verdicts", where a verdict is the allow or deny answer that his server returns.